The phone, not the server, holds the conversation in a beekeeping app, and it keeps only the chat bubbles people can see. The assistant uses Claude Haiku 4.5 with thinking enabled and a forecast tool. When the phone uploads its history along with the forecast, Claude's reasoning is missing from it.

That history is incomplete for the Claude API. In a tool use cycle with thinking, Claude first returns a thinking block, a text response and a tool request. The next request, which carries the `tool_result`, must include every block from that first turn. The thinking block that accompanied the tool request goes back entire and unmodified, including its signature.

The app should therefore store Claude's full response, hidden blocks included, and return it with the forecast. Once the cycle is complete and a new `user` turn begins, that thinking block no longer has to stay in context.